**`BASH_DEFAULT_TIMEOUT_MS` and `BASH_MAX_TIMEOUT_MS`**

`BASH_DEFAULT_TIMEOUT_MS` and `BASH_MAX_TIMEOUT_MS` are environment variables, given in milliseconds, that control the timeout on foreground Bash commands in Claude Code. The first applies when Claude passes no `timeout` parameter with a call and defaults to two minutes. The second caps the `timeout` Claude can request and defaults to ten minutes. If `BASH_DEFAULT_TIMEOUT_MS` is the larger of the two, its value serves as the ceiling.

```bash
export BASH_DEFAULT_TIMEOUT_MS=300000   # 5 minutes
export BASH_MAX_TIMEOUT_MS=900000       # 15 minutes
```